The Compliance API activity `org_hipaa_self_serve_enabled`, which records a primary owner enabling the HIPAA configuration through the self-serve flow, carries three string fields about the documents involved:

- `baa_content_hash`: the hex SHA-256 digest of the Business Associate Agreement that was accepted.
- `baa_version_label`: that agreement's version label, e.g. "2026-05-06".
- `setup_guide_content_hash`: the hex SHA-256 digest of the HIPAA setup guide that was current when the HIPAA configuration was enabled.

It is returned by `GET /v1/compliance/activities`.